Nine event types cover the life of a meeting over Zoom WebSockets, as listed by the partner-built Zoom plugin's event reference. Scheduling, settings changes and deletion map to `meeting.created`, `meeting.updated` and `meeting.deleted`. A meeting's beginning and end map to `meeting.started` and `meeting.ended`. People arriving and departing produce `meeting.participant_joined` and `meeting.participant_left`, while screen sharing produces `meeting.sharing_started` and `meeting.sharing_ended`. The reference files all nine under the heading Meeting Events.